**Neither company nor personal settings work**

Beatriz, a data analyst on a Linux laptop, opened Claude Desktop on third-party (3P) after IT pushed a settings file. The company's setup isn't active, and the configuration she had saved herself no longer applies either.

This is what happens when the managed file, `/etc/claude-desktop/managed-settings.json`, fails the app's ownership and permission checks, for example by being a symlink, not owned by root, or group-writable. The file is rejected and none of its settings are applied. The app still treats the device as managed, and local settings are disabled as well.

Re-entering her own values won't help, because local settings stay disabled until the file is fixed and the app is relaunched. Beatriz should ask IT to correct the file and the `/etc/claude-desktop` directory, then fully quit and reopen Claude Desktop. The app's `main.log` records the reason for the rejection.